While tidying an inherited repository, Colm finds that a former teammate switched off Claude Code's Artifact tool with a key named `disableArtifact`. The team still doesn't use that tool, and Colm is about to copy the same line into a new project.

He should change it first. `disableArtifact` is deprecated in Claude Code, and `enableArtifact` is the key to use for turning the Artifact tool off. Setting it to `false` does the job:

```json
{
  "enableArtifact": false
}
```

The key can go in any settings file: user (`~/.claude/settings.json`), project (`.claude/settings.json`), local (`.claude/settings.local.json`), or managed. One consequence is worth checking with the team before he commits it. A `false` in any file turns the Artifact tool off, and no other file can turn it back on, so a teammate cannot undo a project-level `false` from local settings.